**The 200-workspace figure for Slack Enterprise Grid in Claude Tag**

As many as 200 workspaces receive Claude Tag settings records shortly after an organization owner connects a Slack Enterprise Grid. A Grid with more workspaces than that doesn't have all of them covered by the connection step. For a single Slack workspace, the owner's act of connecting it creates the record. In both cases the Claude Tag API, an Enterprise-only beta, describes a workspace with such a record as set up.